**Why Claude Desktop on 3P drops a gateway URL from a bootstrap server**

When a bootstrap server delivers a gateway address whose origin differs from that of `bootstrapUrl`, Claude Desktop on third-party (3P) discards the address. This rule, called origin pinning, stops applying once `bootstrapOidc` is set, and it never covers a value that comes from an MDM profile, the local configuration file or the Enterprise Admin Console. The gateway key it governs is `inferenceGatewayBaseUrl` (string, since 1.2581.0), the gateway endpoint's full URL.